`gcloud auth application-default print-access-token` supplies the credential for the beta Managed Agents Update Session call on Google Cloud (Anthropic managed). The command prints a Google access token from application default credentials, and the curl request inserts it into a Bearer header through shell substitution:

```bash
-H "Authorization: Bearer $(gcloud auth application-default print-access-token)"
```

The header name matches the direct `api.anthropic.com` call, but the value there is `$ANTHROPIC_API_KEY` rather than a Google token.